A team inherits a Claude API service whose Python code still builds `httpx` objects, and it wants to move to version 1 of the `anthropic` SDK. That version runs on `httpx2`, so those objects would be rejected or would fail at request time. Help for this upgrade exists in two forms. One is a command, `/claude-api upgrade python`. The other is a document, the v1 migration guide, published at `https://github.com/anthropics/anthropic-sdk-python/blob/main/MIGRATION.md`.